An administrator, or the person who created the agent, can prove their identity on a pause request to a self-hosted Claude Managed Agents server with their single sign-on token. That token travels as `Authorization: Bearer $ANTHROPIC_AUTH_TOKEN`, and the key header is left off. Servers start without single sign-on, though, and sometimes a token is out of reach. In either case, fall back to the server API key, sent as `x-api-key: $ANTHROPIC_API_KEY`. The fallback isn't guaranteed to work, because single sign-on settings on the server can turn the key away.